**I stored our org IDs with the `org_` prefix. Must I convert them to UUIDs before querying plugins across organizations?**

No conversion is needed. The `organization_id` query parameter on the Claude Enterprise Plugins API's `GET` endpoints takes the organization UUID shown in claude.ai's settings, and it accepts the `org_`-prefixed form too.

The error codes tell format problems apart from access problems. A value that is neither a UUID nor an `org_` ID returns `400`. A well-formed ID returns `404` when the named organization is not under the key's parent organization or when the Plugins API is not available to it. You also get `404` if a key that can't read linked organizations, such as a `read:plugins` key, names an organization other than its own.